**Q: Turn stopped mid-paragraph, no token. Can users still see the half-written text?**

Usually, yes. When the last response of a Resumable Messages turn (Claude API beta, header `resumption-2026-10-08`) stops inside a block, `content` omits that unfinished block and can even be an empty list. The partial output is available in two places: the response's `incomplete_content` field, and the stream events of that block. An item looks like this:

```json
"incomplete_content": [{ "type": "incomplete_text", "text": "An ind", "citations": null }]
```

You can show that output for any stop except a `refusal`, so check `stop_reason` before displaying it. The field is for information only, so don't send its items back in `messages`.